**I manage our Claude Console org. Can I split Claude Code fast mode usage out from regular usage in the reports?**

Yes. Your organization pays for fast mode together with its other API usage, but the Console can separate the two. On either the Usage page or the Cost page, open the **Group by** menu and choose **Speed**. The results then distinguish fast mode from standard-speed usage.

If **Speed** is missing from the menu, check the dates. The option is offered only when the selected date range contains some fast mode usage, so pick a range that covers a period when someone in your organization used fast mode.